A developer building a warehouse inventory chatbot in Java needs to send the Claude API a request field that has no matching method on the builder. She is considering writing that one call by hand with a raw HTTP library, beside the rest of her SDK code.

The Anthropic Java SDK already handles this case. Its types are designed for convenient use of the documented API, but it also works with parts of the API that are undocumented or not yet supported. Three methods set such request parameters, and the choice depends on where the value belongs in the request:

* `putAdditionalHeader` adds a header.
* `putAdditionalQueryParam` adds a query parameter.
* `putAdditionalBodyProperty` adds a property to the request body.

Her field goes in the body, so `putAdditionalBodyProperty` is the method to use, and the call can stay inside the SDK.